A production clerk photographs the faded plan pinned to the office wall and asks for a floor map, then wonders why he is asked for a better copy. In the Claude for Manufacturing floor-view setup, part of the daily-production-report skill, each label is marked `clear` or `unsure`, and the whole drawing gets a `read_confidence` value:

- `clean`: every label is `clear`.
- `partial`: some labels are `unsure`, and they are listed.
- `poor`: more than a quarter of the machines are `unsure`, or the text cannot be read at normal size.

On `poor`, the skill tells Claude to stop and ask for a clearer plan or a larger export, and never to guess labels. The quarter is a starting cutoff, not a value set by the plant.